**Q: I run a service business and want to know which regulars have drifted away. How does the review-reputation skill in Anthropic's Small Business plugin decide who counts as gone quiet, and who to list first?**

The skill has Claude compare each customer with that customer's own median interval between orders, then rank the results by past value. It avoids sorting by days since last order, because a list ordered by longest gap fills up with perfectly happy annual customers and one-time buyers who were never coming back. An owner who works such a list finds it worthless and stops using it. The skill's position is that fifteen names you will actually call beat two hundred you won't.